A cell culture technician counts cells on several machines and wants to know which export to save from each so the files can be standardized.

The instrument-data-to-allotrope skill in Anthropic's Bio-Research plugin converts instrument data to Allotrope schemas, and it lists five cell counting instruments with native parsers in the allotropy library. Each has a Vendor enum value, its identifier in code, and set file types. Beckman Coulter Vi-CELL BLU is `BECKMAN_VI_CELL_BLU` with .csv. Beckman Coulter Vi-CELL XR is `BECKMAN_VI_CELL_XR` with .txt, .xls or .xlsx. ChemoMetec NucleoView NC-200 is `CHEMOMETEC_NUCLEOVIEW` and ChemoMetec NC-View is `CHEMOMETEC_NC_VIEW`, both with .xlsx. Revvity Matrix is `REVVITY_MATRIX` with .csv. Native parsers are the skill's highest-fidelity tier, so saving the listed type matters. A Revvity Matrix export converts like this:

```python
from allotropy.parser_factory import Vendor
from allotropy.to_allotrope import allotrope_from_file

asm = allotrope_from_file("data.csv", Vendor.REVVITY_MATRIX)
```